**Q: When does `ANTHROPIC_WORKSPACE_ID` count and when is it dead weight? I use both the Anthropic SDK and the `ant` CLI with federation.**

Profiles decide it. Once a configuration profile is loaded, environment variables fill only the fields that the profile leaves out. So `ANTHROPIC_WORKSPACE_ID` supplies `workspace_id` if the profile omits it, and has no effect if the profile sets it explicitly.

With no profile, the two tools differ. The SDK reads the variable for its Workload Identity Federation (WIF) exchange, while `ant` does not pass it into the exchange. For `ant`, put the `wrkspc_...` ID in a federation profile's `workspace_id` field and name that profile:

```bash
export ANTHROPIC_PROFILE="staging-profile"
```